**Code review: a custom IAM policy for a support chatbot on Claude Platform on AWS**

The pull request adds this statement to the role that signs requests with SigV4 to Claude Platform on AWS, the Anthropic-operated Claude API reached through an AWS account:

```json
{
  "Effect": "Allow",
  "Action": ["aws-external-anthropic:CreateInference", "aws-external-anthropic:CountTokens"],
  "Resource": "arn:aws:aws-external-anthropic:*:*:workspace/*"
}
```

**Blocking: the STS permissions are missing.** The gateway calls AWS STS as the calling principal to obtain a JWT for Anthropic, so each caller needs `sts:GetWebIdentityToken` and `sts:TagGetWebIdentityToken`. Without either one, requests return a 403 `permission_error` that names the denied action, even though the inference actions are allowed. Add these statements:

```json
[
  {
    "Effect": "Allow",
    "Action": "sts:TagGetWebIdentityToken",
    "Resource": "*"
  },
  {
    "Effect": "Allow",
    "Action": "sts:GetWebIdentityToken",
    "Resource": "*",
    "Condition": {
      "ForAnyValue:StringEquals": {
        "sts:IdentityTokenAudience": [
          "https://api.anthropic.com",
          "https://platform.claude.com"
        ]
      },
      "StringEquals": {
        "aws:CalledViaLast": "aws-external-anthropic.amazonaws.com"
      }
    }
  }
]
```

**Suggestion: consider a managed policy.** AWS maintains five for common access patterns: `AnthropicFullAccess`, `AnthropicReadOnlyAccess`, `AnthropicInferenceAccess`, `AnthropicLimitedAccess`, and `AnthropicSelfHostedEnvironmentAccess`. Three of them, `AnthropicFullAccess`, `AnthropicLimitedAccess`, and `AnthropicReadOnlyAccess`, are documented as carrying both STS actions already, and administrator access carries them too. If you pick `AnthropicInferenceAccess` because its name matches this service, read its action list first and confirm that the role ends up with both STS actions.

**Note: API keys need one more action.** Should the chatbot switch from SigV4 to an API key, it still needs the two STS permissions and also needs `aws-external-anthropic:CallWithBearerToken` on `"Resource": "*"`.

**After merge.** Send a test request, then look at the usage in the Claude Console at platform.claude.com. The console shows usage, cost, and workspaces, and customers on this platform sign in to it through the AWS Console.